An embedded-systems developer runs Claude Code on the laptop that also holds his toolchains and personal files. He wants a limit on shell commands that doesn't rely on software correctly reading what each command will do.

Sandboxing in Claude Code provides that kind of limit. With it, the operating system restricts which paths Bash commands can write to. The restriction applies whether or not Claude Code's critical-path check recognizes a command. That check examines `rm` and `rmdir` commands for targets such as the filesystem root or the home directory, and it can miss some of them.

He should know two limits before relying on the sandbox. Sandboxed commands can still delete the working directory, so his project folder isn't shielded by it. Also, by default a sandboxed command can be retried outside the sandbox, a behavior that strict sandbox mode turns off.